Marta, a second-year associate on an acquisition, has 200 target contracts and two requests from the partner: a spreadsheet showing each contract's assignment terms, and a list of anything that should worry the buyer. She wonders whether one tool covers both.

In the corporate-legal plugin of Anthropic's claude-for-legal GitHub repository, these are two separate skills. The `tabular-review` skill extracts data points, with one row per document, one column per data point, and every cell cited to source. The `diligence-issue-extraction` skill finds issues. Marta's spreadsheet is therefore a job for `tabular-review`, which she can start from the M&A template:

```
/corporate-legal:tabular-review --template ma-diligence
```

The partner's list of worries is issue-finding, and that work belongs to `diligence-issue-extraction`.